# Pre-restart checklist: settings that depend on other settings

A restart with `docker compose restart cma-server` succeeds even if a self-hosted Claude Managed Agents server can't start, so `docker compose ps cma-server` must show `healthy` afterward. Before restarting, walk `compose.config.yaml` through these pairs. Each line reads "if this is set, that is needed."

## Secret manager

`secret_store.type` selects the external store for vault credentials, and `secret_store.prefix` begins the name of every secret that the server creates there.

- [ ] `aws_secrets_manager` needs `secret_store.region`, the AWS Region holding the secrets, and a prefix whose last character is `/`.
- [ ] `gcp_secret_manager` needs `secret_store.project`, the ID of the Google Cloud project holding the secrets, and a prefix closing with `-` or `_`.
- [ ] `azure_key_vault` needs `secret_store.vault_url`, such as `https://my-vault.vault.azure.net`, and a prefix closing with `-`.
- [ ] `hashicorp_vault` needs `secret_store.address`, a prefix closing with `/`, and a single login method out of `token_file`, `kubernetes`, and `approle`.

## HashiCorp Vault login

- [ ] `secret_store.token_file` needs an outside process, such as Vault Agent, to keep the token in the file current.
- [ ] `kubernetes` needs `secret_store.kubernetes.role`.
- [ ] `approle` needs two settings, `secret_store.approle.role_id` and `secret_store.approle.secret_id_file`.

## Single sign-on

`auth.issuers` lists the OpenID Connect issuers whose tokens are accepted, and it has no default.

- [ ] Every entry needs `audiences` and a `name`, the label used in log lines and in each resource's recorded creator.
- [ ] Every entry needs an `issuer_url` identical to the `iss` claim of its tokens.
- [ ] Every entry needs `roles`, `default_role`, or both.
- [ ] `auth.refuse_server_api_key: true` needs at least one issuer. It departs from the default of `false`, refuses the server API key on all routes, and breaks every admin CLI command that takes the key.